**Someone told me there's a cap of 20 agents. Is that shared between subagents and workflows, and does it mean each subagent can only run once?**

Neither. In Claude Managed Agents (beta), the cap counts unique agents per list. `subagents.predefined_agents`, the agents your agent can delegate to directly, holds up to 20. `workflows.predefined_agents`, the agents a dynamic workflow can use, holds up to 20 of its own. The cap limits distinct entries, not calls: the agent can call several copies of any listed subagent, for instance multiple copies of one reviewer. Every agent works in its own session thread, so the number of copies is bounded by the session's thread limit. Both lists are settings of the `multiagent_20261001` type, which Amazon Bedrock doesn't support.